**`$.command.register` and `command.run` in Claude Code mods**

`$.command.register` adds a slash command from a Claude Code mod, and a `command.run` hook supplies its behavior. Registration belongs in `session.start` and is followed by `return next(e)`. The matcher `{ command: 'standup' }` restricts the second hook to `/standup`, so other commands don't reach it. That hook never calls `next`, because the command has no behavior apart from what the mod provides. In JavaScript:

```javascript
on('session.start', async ($, e, next) => {
  await $.command.register({ name: 'standup', description: 'Summarize what changed today', argumentHint: '[days]' })
  return next(e)
})

on('command.run', { command: 'standup' }, async ($, e) => ({ text: '...' }))
```